**Q: Do I have to create a GitHub token for the Claude Code action? And why do example workflows include `id-token: write`?**

You don't have to. The `github_token` input of the Claude Code GitHub Action, `anthropics/claude-code-action@v1`, is optional. Leave it out and the action authenticates as the Claude GitHub app that you installed during setup with `/install-github-app`. Pass a token only when you want to override that identity.

The permission you noticed is tied to this default. Granting `id-token: write` in the job is what lets the action sign in as the Claude GitHub app:

```yaml
permissions:
  id-token: write
```

It goes alongside the other permissions that the job needs, such as `contents: read` for a report.